A report for leadership covering project updates, key performance indicators (KPIs), risks and action items can be generated with Anthropic's Operations plugin. Updates are pulled from the tools that the user has connected, or the user is asked to supply them. The plugin comes from the GitHub repository anthropics/knowledge-work-plugins, and the slash command that produces this leadership report is `/status-report`.